Suppose a product routes some requests to Claude Fable 5 and others to Claude Sonnet 5.6, and its maintainers want to know what Anthropic has committed to regarding the retirement of each. One page in the Claude Platform docs collects those retirement commitments for every Claude model, which lets the maintainers check both models in a single place. That page is titled "Model deprecations," and its URL is https://platform.claude.com/docs/en/about-claude/model-deprecations.